**Variable expansion errs toward blocking in Claude Code's MCP denylist**

A blocking URL entry keeps matching even when a variable changes its scheme, host, or path scope, whereas Claude Code ignores an allowlist entry in that case. Values come first from the startup environment and managed-settings `env`. A variable that was unset at startup and has no `:-default` can be supplied by settings files outside the repository, user or managed settings for example, and that can only broaden the match. In Claude Code v2.1.219 or later, this is how `deniedMcpServers` entries expand.